Repeating the same style instructions every time Claude makes an artifact (the decks, docs, designs and other work it builds beside the chat) is avoidable. Tone, layout habits and words to avoid can be taught once by saving them in a skill. Getting decks and designs to match a company's brand is handled separately: the organization first sets up its colors, type and components in Claude, which together form its design system.